When a service fails at night, Keiko's on-call routine is always the same: work out what broke, apply a fix, then write up what happened. Her current script only gathers information and changes nothing, so the repair and the write-up still fall to her.

The Claude Cookbook recipe "The site reliability agent", published in February 2026, builds an incident response agent with the Claude Agent SDK. It equips the agent with read-write MCP tools, meaning tools that can make changes as well as look at things. The agent uses them for three jobs: autonomous diagnosis, remediation, and post-mortem documentation, which is the written account of an incident. Those are the three steps in Keiko's routine. She can find the recipe at platform.claude.com/cookbook under Claude Agent SDK and Agent Patterns.